To read exactly what Claude Code intends to do before any file in your project is modified, cycle the permission mode with Shift+Tab and stop when "plan" appears. Describe the change after that, and Claude answers with a complete proposal instead of editing right away. Nothing changes until you have approved it. This propose-then-approve behavior is what Claude Code calls plan mode.